A solutions consultant needs a first draft of a customer explainer before a meeting and wants to know what a single short request in a chat thread can realistically produce.

Anthropic's August 28, 2026 article about Claude Tag, which lets people tag @Claude in Slack, gives one example. Hema Thanki, on Anthropic's product marketing team, posted this in a thread about a sales rep's request:

"@Claude, go through this Slack thread and come up with a one pager that [the requester] is asking for."

Claude returned a two-page draft in about two minutes. It covered what the feature does in plain terms, the business case for it, and what implementation involves, and it added an appendix with more detailed information. That was her starting draft; she revised it with Claude before sending it to the feature's product lead.